When a Zoom integration needs events delivered to its backend, either Webhooks or WebSockets is the primary surface to use. When the need is instead scheduled jobs, reporting, account management or deterministic backend automation, the Zoom REST API is the primary choice. Both mappings come from choose-zoom-approach, the architecture-selection skill in the partner-built Zoom plugin in Anthropic's knowledge-work-plugins GitHub repository.